**I've paged through plenty of REST APIs with page numbers and offsets. Which of those does Anthropic's workspace listing use?**

It uses cursors instead. With List Workspaces on the Claude API (`GET /v1/organizations/workspaces`, beta organization API), you name an object by its ID and get the page adjacent to it. Two optional string query parameters do this. `after_id` returns the page of results immediately after the object with that ID, and `before_id` returns the page immediately before it.

```bash
curl "https://api.anthropic.com/v1/organizations/workspaces?after_id=wrkspc_01AbCdEfGhJkLmNpQrStUvWx" \
    -H 'anthropic-version: 2026-10-21' \
    -H "Authorization: Bearer $ANTHROPIC_API_KEY"
```

There is one exception to backward paging: when you filter with `user_profile_ids[]`, `before_id` isn't accepted, so only `after_id` is available.